**So Claude is the one that checks positions against risk limits and decides when there's a breach?**

That isn't how Anthropic's guide "The AI investment firm" divides the work in its limit-breach use case. A program checks the firm's positions against each risk limit and flags any breach or near-breach. Claude's part starts after a flag is raised. For each one, Claude identifies the trades that caused it, gives a first view of how serious it is, and drafts the escalation. The risk manager then reviews that draft. The sequence runs from a program that detects, to Claude investigating and drafting, to a person reviewing.